**Questions and answers on the Crossbeam Skills plugin**

*What does Crossbeam Skills bring into Claude-assisted sales work?*
According to its Claude marketplace listing, the plugin brings partner overlap, co-sell context and ecosystem signals from Crossbeam into revenue workflows. "Ecosystem" refers to a company's partners, and "co-sell" to selling with a partner's help.

*Which workflows does it target?*
The listing names five: partner outreach, pipeline prioritization, account briefs, ecosystem-qualified prospecting and co-sell plays.

*How many skills come with it, and what are they called?*
There are six. Three names begin with "crossbeam": `crossbeam-api-guide`, `crossbeam-co-sell-copilot` and `crossbeam-ecosystem-prospecting`. The other three begin with "ecosystem": `ecosystem-informed-account-brief`, `ecosystem-informed-outreach-writer` and `ecosystem-powered-pipeline-prioritization`.

*Which skill is dedicated to outbound email?*
That is `ecosystem-informed-outreach-writer`, which the listing says drafts "rep-quality outbound emails."

*Can it write sequences, and how long are they?*
It can. The sequence lengths offered are 1, 3 or 7 emails.

*Is it limited to cold outreach?*
No. The skill is described as covering any sales, partnerships or GTM (go-to-market) motion. Cold outreach is one of the motions listed, alongside warm/intent, re-engagement, expansion, event follow-up, referral and partner angle. A team returning to a contact that has gone quiet would be running a re-engagement motion, for instance, while a team writing after a conference would be doing event follow-up.